**My MCP server fires off its own elicitation request to the client halfway through a tool call. I figured stateless MCP keeps that. Does it?**

No, the flow is different. Under SEP-2575, the Model Context Protocol proposal created 2025-06-18, server-to-client interactions (sampling, elicitation and listRoots) are not sent as independent requests.

Instead, the server embeds what it needs as input requests inside an `IncompleteResult`, a result type from SEP-2322 (MRTR). It comes back from specific request paths, such as `CallTool`, `GetPrompt` and `ListResources`. The client then satisfies those input requests and retries the original request, so your tool call arrives again. SEP-2575 is a Final proposal retained as history, and the current MCP specification is the authority on present requirements.